A developer at a marketing agency validates every incoming payload against a strict schema in the service that screens staff Claude conversations. Any extra field produces an error response, and he wonders whether that will hold up as the sender evolves.

It will not. The Inference hooks protocol (Claude Enterprise only) grows over time, and an AI security server, the endpoint that returns allow or deny verdicts, must never reject a request over an unrecognized field or block type. It reads what it knows and ignores:

* unknown fields anywhere in a frame (the request body)
* unknown keys in `metadata`
* new `source.application` values
* content blocks and labels with an unrecognized `type`
* messages whose `role` is neither `user` nor `assistant`

One thing must not be skipped. A tool's arguments in `input` are not protocol fields, so his scanner should inspect them even when their names are unfamiliar.